**Recording a skill's requirements and licensing terms**

A skill author may want to note which products a skill targets or what a system needs before using it. The Agent Skills spec provides the `compatibility` field in `SKILL.md` frontmatter for this, and the string can be 500 characters at most. The same spec defines `license` for the license that covers the skill. In Claude Code, both fields are accepted, yet neither triggers any action.

```yaml
---
description: What this skill does
compatibility: Requires git
license: Apache-2.0
---
```